**Q: My Claude Code cloud session is working on my fork, and now I need the upstream project too. The upstream belongs to another GitHub owner, so I assume I have to start over in a new session?**

No restart is needed. Claude Code 2.1.282, dated September 24, 2026, added attaching a repository from a different GitHub owner to a running cloud session that already has one. A fork's upstream is a typical case: the session keeps your fork and gains the original project's repository as well. The feature also covered cloud sessions started from Slack, so a session you launched from there can take the second repository too.